**If a platform has preserved thinking for the Messages API, surely it has it for Managed Agents as well?**

That's true on only three platforms. Preserved thinking, which determines whether Claude can use a thinking block from an earlier turn, comes with Managed Agents on the Claude API, Claude Models on Google Cloud (Anthropic managed), and Claude Platform on AWS. The first two cover nine models. Claude Platform on AWS covers seven, with no Claude Mythos model.

For the remaining platforms, the Messages API is the only API listed for preserved thinking:

* Amazon Bedrock
* Amazon Bedrock (bedrock-runtime)
* Claude Models on Google Cloud (Google managed)
* Microsoft Foundry (hosted on Anthropic)
* Microsoft Foundry (hosted on Azure)